**Polling is the default in MCP Tasks**

Polling, in which the client repeatedly calls `tasks/get` with a task ID, is the default way to track a task in MCP Tasks, the Model Context Protocol extension for long-running operations. Notifications are an alternative with a condition attached: if the server supports task notifications (`notifications/tasks`), clients can rely on them instead of polling for status.